Ngozi, a data engineer, arrives to find that her import job's container crashed overnight. She wants to read what it printed before it died, look around inside the pod, and see how busy the cluster is.

The example Kubernetes Operations skill in the plugin-dev advanced plugin example (enterprise-devops sample, anthropics/claude-plugins-official) collects debugging commands for all three goals. Adding `--previous` returns the logs from the crashed container:

```bash
kubectl logs <name> --previous  # logs from crashed container
```

Two forms of `kubectl exec` execute commands in a pod, one running `/bin/sh` with `-it` and one running `env`:

```bash
kubectl exec -it <name> -- /bin/sh
kubectl exec <name> -- env
```

Resource usage comes from `kubectl top`, for nodes or for pods:

```bash
kubectl top nodes
kubectl top pods
```